Every Monday the owner of a climbing gym pastes route names into a chat window to draft the member email, and the gym's Ruby developer wants a script on AWS to do it instead. The Ruby SDK reaches Claude in Amazon Bedrock on the `bedrock-mantle` endpoint through `Anthropic::BedrockMantleClient`. Add the gems with `bundle add anthropic` and `bundle add aws-sdk-core`, create the client with `aws_region:`, and give `client.messages.create` the keywords `model:`, `max_tokens:` and `messages:`.

```ruby
require "anthropic"

client = Anthropic::BedrockMantleClient.new(aws_region: "us-east-1")

message = client.messages.create(
  model: "anthropic.claude-sonnet-5",
  max_tokens: 1024,
  messages: [{role: "user", content: "Draft an email about three new routes."}]
)

text_block = message.content.grep(Anthropic::Models::TextBlock).first
puts text_block.text if text_block
```

The `grep` call filters the reply's content to text blocks, and `.first` takes the earliest one.